**Handoff note: bringing an acquired team's email domain into the Compliance API Activity Feed**

You are taking over the integration of the team we acquired, whose members use `studio.example.com` addresses. Here is where things stand.

*The gap.* Our parent-key export from the Activity Feed shows no new email-link sign-ins, sign-outs, or trusted-device events for them. These are account-level activities: they belong to a member's account, and the feed records them only when the parent organization has verified the member's email domain. We verified `example.com`, but that does not extend to subdomains, so `studio.example.com` needs its own verification.

*Old entries you may see.* A few such activities for these members are dated earlier. Until about 17:00 UTC on November 13, 2026, the feed could record them for unverified domains too, and what it recorded then has been kept.

*The fix.* Use the **Verify your domain(s)** step in Set up single sign-on (SSO). Recording begins at verification, and activity from the unverified stretch will not be filled in afterward.

*Why it isn't done yet.* Our parent organization requires SSO, so the newly verified domain would require it too, for the same products. That reaches every person with a `studio.example.com` address, whether or not they are a member, and anyone absent from our identity provider could no longer sign in. Finish setting them up there first.

*What cannot be fixed.* Two members signed up with `gmail.com` addresses. We cannot verify that domain, so the feed records no account-level activities for them. The sandbox organization that has no parent organization receives none at all.